If a person declines an approval request in Claude Platform OAuth (beta), the browser returns to your redirect URI with `error` set to `access_denied`, along with `error_description`, `state`, and `iss`. That last parameter isn't limited to failures, since all redirects from `auth.claude.com` to your app include it. It is there because the service follows authorization server issuer identification, the standard published as RFC 9207.